**Q: New here. Is the website the only way to launch a Claude Code session in the cloud?**

The website is one of several places where you can start a Claude Code cloud session:

- **Browser:** go to claude.ai/code, also called Claude Code on the web.
- **Phone:** open the **Code** tab in the Claude mobile app.
- **Desktop app:** when you start a session, pick an environment under **Cloud** in the environment selector.
- **Terminal:** run `claude --cloud` with a task description.

```bash
claude --cloud "Fix the authentication bug in src/auth/login.ts"
```

You need a Pro, Max, Ultra, or Team plan, or an Enterprise seat that includes Claude Code.